**Q: We bill internal work to WBS codes. Can I see what Claude costs per code, or do I have to build my own mapping in a spreadsheet?**

Claude's project tags, in beta on Claude Enterprise plans for eligible organizations, cover this. You label each Claude project with a code your organization already uses, whether that's a work breakdown structure (WBS) code, a charge code, or a client-matter number. Most spend in those projects can then be viewed by tag, either in your organization settings or through the API.

The boundary is the project. Tags only work inside projects, so a chat someone starts outside any project gets no tag and won't roll up under your WBS code.